Picture a team that plans to do its security work through the API in Claude Console but applies from its Claude account instead. The approval would land on the wrong organization, because Anthropic treats Claude and Claude Console accounts as separate organizations and approval doesn't transfer between them. Checking which organization you're signed in to before applying avoids that mistake. This is the "right account" requirement of the Cyber Verification Program (CVP), and it applies to every access tier.